Claude's conduct in a Slack channel during the time a guest is present has its own Claude Tag setting. Terraform shows it as a group of three nested, read-only attributes: `restrict`, `channel_only` and `allow`. To inspect them for a connected workspace with the Anthropic Terraform provider, read `settings.guest_policy` from the `anthropic_beta_claude_tag_slack_workspace` data source.

```hcl
output "guest_restrict" {
  value = data.anthropic_beta_claude_tag_slack_workspace.main.settings.guest_policy
}
```